While a due-diligence assistant on Claude Fable 5 works through spreadsheets and slide decks, users watch a spinner with canned captions the developer wrote himself. He wants real status text, and deeper work on hard questions only.

Claude Fable 5.1 adds four features over Claude Fable 5. `thinking.display: "updates"` supplies progress updates, and per-message `effort` sets how hard the model works message by message. The other two are turn-scoped `clear_at` system messages and content provenance.

At the same $10 / $50 per million tokens, Claude Fable 5.1 is also stronger at knowledge work with documents, spreadsheets and slides, multistep research, vision, long-context retrieval, computer use and long-running agentic coding. Three breaking changes apply: forced `tool_choice` returns a 400, thinking blocks are bound to the producing model, and editing earlier turns invalidates them. For new work, `claude-fable-5-2` is preferred.